The agent loop of a theatre company's stage-cue planner treats every ending the same way: if a tool call is visible in the response, it executes it. The developer wants proper rules for the less common endings.

Because the cue-sheet tool sets `eager_input_streaming: true`, a streamed Claude API response can contain a `tool_use` block that was cut off mid-input and still parses. The loop should branch on `stop_reason`:

| `stop_reason` | Run tools? | Next step |
|---|---|---|
| `tool_use` | Yes, after validating input | Return results |
| `refusal` | No | Stop |
| `schema_enforcement_failed` | No | Stop |
| `pause_turn` | No | Continue the turn |

`pause_turn` is the one that differs: the work goes on, but no tool is executed at that point. A visible `tool_use` block is never sufficient on its own, since any stop other than `tool_use` can leave its input incomplete.